Patent law and standards give their name to four tools that Claude gains from one marketplace plugin, with the prefixes list, read, search and grep. Written out in full, the identifiers are `grep_patent_law_and_standards`, `search_patent_law_and_standards`, `read_patent_law_and_standard` and `list_patent_law_and_standards`. All four belong to Solve Intelligence, the plugin that connects Claude to Solve Intelligence for patent workflows.